The `/ip-clause-review` skill in Anthropic's claude-for-legal repository has Claude test two links among an agreement's IP clauses. First, the warranties should cover everything the license grant covers: according to the skill, a non-infringement warranty limited to patents leaves gaps in a license that also covers copyrights and trade secrets. Second, the indemnity should cover what the warranty promises, since the skill describes a warranty without an indemnity as "a promise without a remedy."